Carrying knowledge from one session to the next matters for some agents: a support agent benefits from knowing what a customer reported before, and a project assistant from knowing what was decided a week ago. In the Claude API, state that lasts across conversations comes from one more entry in the `tools` array that already holds the agent's working tools. That entry is the memory tool, shown here next to bash:

```json
{
  "tools": [
    { "type": "memory_20250818", "name": "memory" },
    { "type": "bash_20250124", "name": "bash" }
  ]
}
```